**Can I click a machine on the floor map in the daily production report to see its history or current status?**

No. The floor view in the daily-production-report skill of Anthropic's Claude for Manufacturing plugin is a static schematic of the plant floor with each machine's numbers placed where the machine sits. It has no click-through detail, no per-machine trend and no live status. What it shows is the state at the last data export. For detail on one machine, read the OEE (overall equipment effectiveness) table printed below the schematic, which carries all three OEE components for every machine: availability, performance and quality.